A workspace API key for Claude Platform on AWS, which Claude Code reads from the variable `ANTHROPIC_AWS_API_KEY`, is a long-lived secret generated in the AWS Console. Treat it like any other production credential. Claude Code's user settings file has an `env` block, and placing the key there is a convenient way to scope it to your machine without exporting it globally.